# How to write a first step with the Claude Code Base Action

The Claude Code Base Action is a GitHub Action that installs and runs Claude Code with the inputs that a workflow provides. A step comes together in four moves.

1. **Supply exactly one prompt.** Put the text itself in `prompt`, or put the path of a file that contains it in `prompt_file`. One of these inputs must be present, and both cannot be used together.
2. **Add a credential.** For direct access to the Anthropic API, use `anthropic_api_key`. A Claude Code OAuth token in `claude_code_oauth_token` can replace the API key.
3. **Pass any CLI arguments.** Whatever appears in `claude_args` goes directly to the Claude CLI. The step below uses it for `--allowedTools`.
4. **Read the results.** The action has four outputs. `conclusion` reports the execution status as 'success' or 'failure', and `execution_file` gives the path to the JSON file that holds the execution log. The other two are `structured_output` and `session_id`.

This step reads its prompt from a file and authenticates with an API key:

```yaml
- name: Run Claude Code with prompt file
  uses: anthropics/claude-code-base-action@beta
  with:
    prompt_file: "/path/to/prompt.txt"
    claude_args: '--allowedTools "Bash(git:*),Read,Glob,Grep"'
    anthropic_api_key: ${{ secrets.ANTHROPIC_API_KEY }}
```

To use an OAuth token instead, replace the last line:

```yaml
    claude_code_oauth_token: ${{ secrets.CLAUDE_CODE_OAUTH_TOKEN }}
```

The action enforces no trust boundaries of its own, so the caller is responsible for ensuring that the prompt and the working directory are trusted.